An accountant planning a startup has held many interviews with small landlords, and most describe the same trouble. She keeps scheduling more because she still isn't completely sure.

Anthropic's Founder's Playbook speaks to her hesitation in its third criterion for leaving the Idea stage: "Do you have enough signal to justify building?" It says a founder will never have certainty at this stage, and that waiting for it is its own failure mode. More interviews will not deliver the guarantee she wants.

The Playbook does not excuse her from evidence either. Its standard is enough qualitative evidence that committing to an MVP, a first version of the product, is a reasoned decision rather than an act of faith. The question for the accountant is whether she can explain her decision to build from what the landlords told her. If she can, remaining doubt is expected.